# When Claude asks before using a site through Claude in Chrome

Claude in Chrome, Anthropic's extension for Google Chrome and Microsoft Edge, lets Claude act in a user's own browser from Claude Desktop on third-party (3P). Whether Claude stops to ask first depends on the permission mode, the site and the app version.

The baseline is a question for each site. Outside **Auto mode** and bypass permissions mode, the user approves a site before Claude uses it. From Claude Desktop 19.28495.1 onward, a task in **Auto mode** behaves as a Code session does and uses most sites with no such question. From Claude Desktop 20.24353.0 onward, a task set to **Skip all approvals** also uses most sites without asking.

The word "most" reflects two rules that hold in every mode. On a site that Anthropic rates as high-risk, Claude asks before each action. On a site that the admin has blocked, Claude can't work at all.

An admin who wants the question on every site changes two settings on the **Capabilities** page: **Allow Auto mode** goes off, and **Disable bypass permissions mode** goes on. The same changes are needed in any permission policy that sets these options. This choice has a cost, because the safety classifier then stops reviewing Claude's actions on a site.

Two further limits apply to web work in Claude Desktop on 3P. Claude can find sign-in codes only after that capability has been turned on. The **Let Claude try** option for CAPTCHAs isn't offered on 3P.